Priya, a chief of staff, returns from a month of travel and rereads four long Friday emails from her CEO, copying the decisions into a notes file by hand. A developer on her team wants to turn that chore into a button.

The email-agent demo in the anthropics/claude-agent-sdk-demos repository has an example for this job. Its Actions Specification (v2) describes actions, which are specific operations that a user triggers with one click in the chat. Each comes from a TypeScript template that exports a `config` and a `handler`. The template "Summarize CEO Weekly Updates" lives at `agent/custom_scripts/actions/summarize-weekly-updates-from-ceo.ts` and produces a concise summary of the CEO's weekly update emails, focused on key initiatives and decisions. Its `config` includes these fields:

```typescript
id: "summarize_ceo_weekly_updates",
name: "Summarize CEO Weekly Updates",
icon: "📊",
```

During conversation, the chat agent creates an instance of the template with parameters filled in, and Priya clicks it.